A restaurant reservation bot exits its action loop as soon as one step fails and sends back only the results gathered so far. The next request to Claude is rejected outright, even though the failure itself was reported properly.

The missing answers are the cause. With the browser use tool (`browser_toolset_20260801`), the Claude API requires a matching `tool_result` for every `tool_use` from an earlier turn that called one of the toolset's member tools. Calls the application never ran after a failure count too, and an unanswered one causes an `invalid_request_error`.

The bot's loop should keep going through the remaining calls without executing them, answering each by its own `tool_use_id`:

```json
{
  "type": "tool_result",
  "tool_use_id": "toolu_01FkP8rTz6uYh2mNq4LsXw7v",
  "toolset_name": "browser",
  "is_error": true,
  "content": "Not executed: an earlier action in this turn failed."
}
```